**Decision Guide: Which Question Structure Fits the Meeting**

Anthropic's `dd-meeting-prep` skill (private-equity plugin, anthropics/financial-services repository on GitHub) is meant for use ahead of any diligence meeting or call. It orders questions by priority and topic, and the structure changes with the type of meeting.

**If the meeting is with the target's management**, the trigger phrase "prep for management meeting" applies. The list has six groups: Business Overview (the warm-up), Revenue & Growth, Competitive Positioning, Operations & Team, Financial Deep-Dive and Forward Look.

**If it is an expert network call**, use "expert call questions". The suggested questions cover the company's market positioning, secular trends in the space, the strongest competitors and the reasons for their strength, risks for an investor, and what the expert would diligence most carefully as a buyer.

**If it is a customer reference**, use "customer reference questions". These ask how the customer found the company and why it chose it, which alternatives it evaluated, what is done well and what could improve, the likelihood of renewing or expanding and what would change it, and the reaction to a 10-20% price rise.

**For a more general request**, "diligence call prep" and "meeting prep for [company]" also trigger the skill.

In every case Claude's first step is to ask for context. The meeting type can be a management presentation, expert call, customer reference, advisor check-in or site visit. Claude also asks who is attending from the target or third party, whether the focus is a full overview or a financial, commercial, operational or tech workstream, what is known from prior meetings, the CIM (confidential information memorandum) and the data room, and which concerns to probe.